**Q: What did Anthropic announce on November 10, 2026 about whiteboards and spreadsheets in Claude?**

Anthropic launched two new products in beta that day and moved a third to general availability. Claude Whiteboards is a shared board where a team brainstorms with Claude. Claude Sheets is a spreadsheet that Claude builds and edits with you. Both arrived as betas on November 10, 2026. The third product already existed as Claude Dashboards, and on the same date it became generally available under a new name, Claude Data, adding data stories, certified queries, and live sharing. Anthropic made Whiteboards, Sheets, and Data available on all paid plans.